Claude Managed Agents, Anthropic's suite of APIs for building and deploying production-grade agents, decouples "the brain from the hands." The harness that calls Claude runs separately from the sandbox where code executes. What connects the two is the session, which is an append-only log of every model call, tool call and result.